**Can I add up how much space my Claude Files API uploads take? Not sure which properties come back when I list them in TypeScript.**

You can. Every file object that `client.files.list()` yields in the TypeScript SDK includes `id` (the file ID), `filename` (the file's name) and `size_bytes` (the size in bytes). Summing `size_bytes` gives you a total:

```typescript
import Anthropic from "@anthropic-ai/sdk";

const client = new Anthropic();

let total = 0;
for await (const f of client.files.list()) {
  console.log(f.id, f.filename);
  total += f.size_bytes;
}
console.log(`${total} bytes`);
```

For comparison, total storage is 1 TB per organization and the maximum file size is 500 MB. This code needs `@anthropic-ai/sdk` 0.119.0 or later and sends no beta header. The Files API isn't available on Amazon Bedrock or Google Vertex AI.